Cheaper moderation and slightly weaker results can come from the same change. When a developer packs more user messages into each content moderation prompt sent to the Claude API, costs can fall, while quality might drop a little. The best balance depends on the needs of the particular application, and it may take trying different message counts to locate it. The quantity being tuned in those experiments is the batch size.